A classroom quiz tool sends student answers to the Claude API for feedback. When a teacher presses "Collect," thirty submissions go out at once and several come back as rate limit errors. The developer is puzzled, because the logs show only thirty requests in that minute against a limit of 60 requests per minute (RPM).

Claude API rate limits can be enforced over intervals shorter than a minute. A rate of 60 RPM, for instance, might be enforced as 1 request per second. A short burst can exceed the limit and trigger errors even when the total for the minute looks safe.

For the quiz tool, the fix is to stop firing all submissions together. The developer places them in a queue and releases them at an even pace, about one per second under a 60 RPM limit.